**Why would I split a big job into several prompts for Claude when I could send one long prompt?**

The technique you're describing is prompt chaining: breaking a complex task into smaller subtasks that are handled one at a time. Reference answers in the evaluation set of the Claude Cookbook guide "Retrieval augmented generation" (July 2, 2024, from the Claude 3 era) give the reason. Each subtask gets Claude's full attention, which improves accuracy and reduces errors and inconsistencies compared with handling everything at once.

Two separate questions in that evaluation set made the point, one about accuracy and one about errors and inconsistency. Both traced the benefit to smaller, more manageable pieces that Claude can focus on individually.